A user profile's `name` on Claude Platform is meant for the real-world name of the end customer that the profile represents. When that customer is a company, use its legal name, provided you know it. The field is optional. If the name is one you can't share, leave `name` out and send `external_user_details.name_hash`, a hash you compute yourself, instead.